How many skills can one agent draw on in Claude Managed Agents? The maximum is 500 references per agent. An organization with a library of 620 skills therefore cannot list them all on a single agent and has to select no more than 500 for it. The limit applies to the optional `skills` array, a top-level field of the persisted, versioned agent object created through `/v1/agents`.